A ninth-grade English teacher compares notes with a colleague from the elementary school. The colleague's differentiated plan carried a warning about decoding and fluency, and his own plan has none. This follows the design of Anthropic's `k12-lesson-differentiation` skill. Its foundational literacy flag, a note in the teacher plan saying that comprehension scaffolds will not close a decoding or fluency gap, is left out for grades 6–12 unless there is a specific signal of a late-identified reading disability. The skill's English language arts reference explains that at those grades, below-level comprehension difficulty is more likely caused by vocabulary gaps, thin background knowledge, or weak inference skills. Without that specific signal, a ninth-grade plan does not carry the flag.